**Q: Since all Claude models can think, I figured a `thinking` setting that works on one will work after I swap the model ID. True?**

The first half is right and the conclusion isn't. Thinking, Claude's reasoning before it answers, is available on every model. The default and the accepted values of the Messages API's `thinking` field are set model by model.

Turning the feature off is the clearest case. `thinking: {"type": "disabled"}` works only on models that accept that value, so acceptance on your current model says nothing about the next one. Defaults vary too: thinking is on by default in the Messages API, and where it's off by default you have to set `thinking` to enable it.

Check the new model's default and accepted values whenever you change the model ID.